**I think the ThoughtSpot Spottercode plugin talks to spottercode.thoughtspot.app. Have I got the address right?**

That address is correct. The ThoughtSpot Spottercode plugin in the Claude marketplace includes a connector, meaning the part of the plugin that links to an outside host, and that connector is named Spottercode. The listing describes it with the words "Connects to spottercode.thoughtspot.app". Spottercode appears first under "What's included" on the plugin's page, ahead of three guidance items about ThoughtSpot developer documentation: `get-developer-docs-reference`, `get-rest-api-reference` and `get-visual-embed-sdk-reference`.